**Q: So my cancel request on an MCP task came back fine, and I was about to show "stopped" in my UI, but then I wondered whether that response actually proves anything. Does it?**

It doesn't prove the task has stopped. Under SEP-2663, the MCP Tasks Extension proposal created 2026-04-27, a server may record your `tasks/cancel` request and acknowledge it before the worker running the task has changed the task's status. In many applications that worker also decides whether to honor the cancellation at all. Don't read the acknowledgment as strongly consistent.

To learn the status after cancelling, call `tasks/get`, the same code path you use for every other look at task state, and update your UI from that. SEP-2663 has Final status and is kept as a historical record, with the current MCP specification as the authority.